`IChatMsgInfoBuilder` is the builder object behind every message sent in the Windows Meeting SDK chat example of the partner-built Zoom plugin in Anthropic's knowledge-work-plugins repository. It comes from `IMeetingChatController::GetChatMessageBuilder()`. The code calls `SetContent`, `SetReceiver` and `SetMessageType` on it, then `Build()` produces an `IChatMsgInfo*`, which goes to `SendChatMsgTo`. Null checks guard three objects before use: the controller, the builder and the built message.

```cpp
if (!g_chatController) return;

IChatMsgInfoBuilder* builder = g_chatController->GetChatMessageBuilder();
if (!builder) return;

builder->SetContent(message);
builder->SetReceiver(0);
builder->SetMessageType(SDKChatMessageType_To_All);

IChatMsgInfo* msgInfo = builder->Build();
if (msgInfo) {
    g_chatController->SendChatMsgTo(msgInfo);
}
```